# Self-test: web access in multiagent Claude Managed Agents sessions

In a multiagent session, a coordinator agent calls roster agents, which work in their own threads. Each agent may configure `web_search` and `web_fetch` in `agent_toolset_20260401`. Try each question before reading its answer.

**1. The coordinator blocks `ads.example.com` for `web_fetch`, and a roster agent blocks `tracker.example.net`. What is blocked in the roster agent's thread?**
Both. Block-lists combine as a union. A roster agent obeys its own lists, the lists of each agent that called it, and the coordinator's current lists, all at once.

**2. The coordinator allows `example.com`. Can a roster agent gain `arxiv.org` by allowing both domains?**
No. Allow-lists intersect, leaving `example.com`. Roster agents can tighten web access but cannot expand it.

**3. The roster agent allows only `arxiv.org` instead. Does the tool disappear?**
It stays available, but the two allow-lists share nothing, so each call fails with `url_not_allowed`. The tool description informs the model of this. Keep roster allow-lists within the coordinator's.

**4. The coordinator sets `max_content_tokens` to 50000 and the roster agent sets 80000. Which applies to the roster agent?**
80000. This cap on fetched text is not merged across agents. The agent's own value wins; otherwise the caller's is used, then the coordinator's. `user_location`, which gives `web_search` an approximate place, resolves the same way.

**5. What does a `{"type": "self"}` roster entry use?**
It follows the coordinator.

**6. Which allow-list governs the outcome grader?**
None is needed, because the grader runs with neither `web_search` nor `web_fetch`.